An administrator at a robotics company manages Claude Tag from a Go script. Each new team needs its own bundle, with the right name, credentials and domains, and some teams should have a repository that is read-only. He wants the script to do all of this.

Claude Tag Bundles gained these abilities in the Anthropic Go SDK across two releases. Version 2.22.0, released on 2026-12-14, added read-only repositories to Claude Tag Bundles. Version 2.27.0, released on 2026-12-22, added support for creating and renaming Claude Tag Bundles, and for their credentials and domains.

A script that only needs read-only repositories works from 2.22.0 onward. His script also creates bundles, renames them and handles their credentials and domains, so it needs 2.27.0 or later.